**Range limits for `claude_project_id` and Project tags in Get Cost By Dimension**

`claude_project_id` (Claude Enterprise only) and Project tags restrict date ranges in the Claude API's beta `GET /v1/organizations/analytics/cost`. Grouped only by them, ignoring `cost_type` and `token_type`, a range may span 3 days at most with `time_bucket_width` "1h" and 6 hours with "1m". Adding any other dimension requires daily buckets or none, an `ending_at`, and at most 3 days. A parent organization's API key can group by `claude_project_id` only with daily buckets or none, can't group by a Project tag, and can't add other dimensions.